Finding that a Messages API feature is not among the named exclusions does not prove that a Swift app can use it through Apple's Foundation Models framework. The deciding question is whether Apple's Foundation Models provider protocol has a representation for the feature. If it has none, the feature is unavailable, named or not. The exclusions spelled out for the beta Claude for Foundation Models package (beta headers, token counting, the Files API, batch processing, stop sequences and prompt caching controls) illustrate that boundary without covering all of it.